A dance school's newsletter tool should print the agent's words and nothing else. The developer tries `System.out.print(block.text())` on replies from a Claude Managed Agents session, and wrapper output fills the console where sentences should be.

In the Anthropic Java SDK, an agent-message event holds a collection of content blocks, reached through `event.asAgentMessage().content()`. On each block, `text()` is optional, and the value inside it is a text block whose own `text()` method returns the words. `ifPresent` unwraps the value and skips blocks that have none:

```java
// inside the loop over client.beta().sessions().events().streamStreaming(session.id())
if (event.isAgentMessage()) {
    event.asAgentMessage().content().forEach(block ->
        block.text().ifPresent(textBlock -> System.out.print(textBlock.text())));
}
```

The `isAgentMessage()` check comes first because the same stream also carries tool-use, status and error events.